A machine installed last month could vanish from a plant map if the saved layout predates it. To stop an outdated layout from hiding such a machine, any asset that turns up after the layout's confirmation is named in a list as new since the layout was confirmed, and no position on the schematic is assigned to it. This is how the floor view works in the daily-production-report skill of Anthropic's Claude for Manufacturing plugin.